A Java service writes one-line push notifications for a ski resort's snow reports. Its output limit was sized to fit that single line. Since the switch to Claude Sonnet 5.6, some calls finish with no notification text, and the developer has patched over it with a retry loop.

The empty results come from the limit. On Claude Sonnet 5.6, thinking counts toward `max_tokens`, which is `maxTokens` in Java and PHP and `MaxTokens` in C# and Go. When thinking uses up the allowance, the Messages API response stops with `stop_reason: "max_tokens"` before any text is written. Thinking is also billed as output, so those tokens cost money even without an answer.

The service should check the stop reason on each response and raise `maxTokens` to leave room for thinking. Starting at `low` effort makes Claude Sonnet 5.6 think less.